**`permissions.defaultMode` in VS Code and in cloud sessions**

`permissions.defaultMode` sets the permission mode that new Claude Code sessions start in, and two surfaces treat it more narrowly. For conversations the VS Code extension starts, Claude Code reads only the values from user settings, managed settings, and `--settings`. In cloud sessions, Claude Code honors just four values from this key: `acceptEdits`, `plan`, `default`, and `auto`.